Nightly builds that Claude Code kicks off on Sofia's runner host take a variable amount of time, and she wants the session kept only while a build is running.

Her Claude Code self-hosted runner (public beta on Team and Enterprise plans) runs as a non-root user and uses `--hold-idle-file`, available in v2.1.311 or later. The hold stays active when the directory's owner touches the file from the host more often than every three minutes; the first `touch` creates it. With the directory owned by `root`, she adds this to root's crontab:

```text
* * * * * pgrep -x nightly-build > /dev/null && touch /var/lib/claude-hold/hold-idle
```

It runs once a minute and touches the file while a process named `nightly-build` exists. The check must stop matching when the builds finish, or every idle session on that runner stays held until the `--max-hold-min` cap.